**Choosing a transport for each Claude client**

Which client you use decides how it reaches Anthropic's TypeScript MCP server for Claude Managed Agents (`managed-agents/mcp-server-typescript` in claude-quickstarts). For claude.ai, the server is added as a custom connector, which needs a deployed URL plus a bearer token and communicates over Streamable HTTP; the file that starts it is `src/server-http.ts`. Claude Desktop and Claude Code take the other route, talking over stdio to a process on the local machine whose entrypoint is `src/server.ts`.